**`/access-policies` and `/bootstrap` compared**

Two commands in the Claude for Microsoft 365 Install plugin are described with the verb "build", and they produce different things. The plugin itself, found in the Claude marketplace on claude.com, exists to provision direct cloud access for the Claude Office add-in by way of an LLM gateway, Azure AI Foundry, Bedrock or Vertex AI.

| | `/access-policies` | `/bootstrap` |
|---|---|---|
| What it builds | The `access_policies` value | The bootstrap endpoint |
| What that output concerns | Allowing or denying add-in features | Per-user MCP servers, skills and dynamic config |

The output of `/access-policies` is about permission. The `access_policies` value is granular and IAM-shaped, meaning that it follows the form used in identity and access management, and it states which features of the Claude Office add-in are allowed and which are denied.

The output of `/bootstrap` is an endpoint. Its subject matter is per-user MCP (Model Context Protocol) servers, skills and dynamic config.

Both commands belong to a plugin with a broader set of provisioning tasks. Claude for Microsoft 365 Install produces the add-in's customized manifest, guides the Azure admin consent step, and uses Microsoft Graph extension attributes to write config for individual users.